A university's course-catalog assistant reaches Claude through different clouds on different campuses. The platform team asks whether discounted resends after a refusal work everywhere, and whether a token issued to one service can be spent by another.

Fallback credit bills a retry on another model at cache read prices when the retry sends the refusal's token. It is in beta, behind the header `fallback-credit-2026-07-01`, on each of these:

- Claude API
- Claude Platform on AWS
- Microsoft Foundry
- Amazon Bedrock
- Amazon Bedrock (bedrock-runtime)
- Claude Models on Google Cloud (Anthropic managed)
- Claude Models on Google Cloud (Google managed)

Amazon Bedrock and Google managed Claude Models on Google Cloud have no workspaces, so the token there is bound to the caller identity. On those campuses the retry goes out under the identity that received the refusal. Some cloud platforms can also omit `fallback_has_prefill_claim`, so only an explicit `false` should skip continuing a partial response.